An added host in a Docker Compose deployment of a Claude Enterprise MCP tunnel uses its first host's certificate authority (CA). When the tunnel switches to a CA that setup added, the switch is done on the first host, and the new certificate then has to be copied to each added host. The tool call test comes only after every added host has the new server certificate. Don't run setup on an added host, where it can add a second CA to the tunnel and replace that host's certificate.